**Reporting an Agent SDK error that has no troubleshooting entry**

A developer who meets a Claude Agent SDK error with no matching troubleshooting entry has two options: look through the open issues for the same problem, or file a new issue. Two details belong in a new report, namely the complete text of the error and the version of the SDK in use. Both options lead to the SDK repositories on GitHub, which are `anthropics/claude-agent-sdk-python` for Python and `anthropics/claude-agent-sdk-typescript` for TypeScript.